`compaction.summary_triggers` is meant for self-hosted Claude Managed Agents deployments whose model gateway, proxy, or inference provider refuses compaction requests. On an upgrade from 0.17.0 or earlier, enter every model ID under it together with a token count equal to 60% of that model's context window. For example, a window of 200,000 tokens would give a count of 120,000. Long sessions fail in such a deployment if the setting is left out.